**`.claude/workflows/` in Claude Code**

`.claude/workflows/` holds dynamic workflows for Claude Code, one per `.js` file. A dynamic workflow is a script that the runtime executes to spawn and coordinate many subagents. The directory is loaded at startup when workflows are on, and each saved workflow runs as a `/<name>` command. To add one, have Claude write a workflow, then run `/workflows` in the session and save it here.